**Measuring the input size of a Claude conversation**

To learn how many input tokens a message list amounts to, with or without tool definitions, a short Python helper is enough. This one counts for Claude Sonnet 5.5 and passes the tools along only when there are any:

```python
def count_tokens(messages, tools=None):
    if tools:
        response = client.messages.count_tokens(
            model="claude-sonnet-5-5", messages=messages, tools=tools
        )
    else:
        response = client.messages.count_tokens(
            model="claude-sonnet-5-5", messages=messages
        )
    return response.input_tokens
```

Here `client` is an `anthropic.Anthropic()` instance. The figure comes from `response.input_tokens`, returned by the `count_tokens` method of the Anthropic Python SDK's `client.messages`.